**An agent whose busiest tools need no lookup**

Consider an agent with hundreds of tools, four of which handle most requests. Deferring those four would mean that Claude has to discover them through search before calling them. The recommended arrangement for tool search in the Claude API, on Claude 4.5 and later models, keeps the 3–5 most used tools in context from the start so that they are callable right away. Achieving it requires only that their definitions contain no `defer_loading` field.